"Do we need someone's sign-off before we plug in our key?" asks the lead developer of a warehouse inventory assistant built on Claude Platform. Her team is about to attach its own encryption key and has heard that Anthropic must approve something first.

The sign-off is approval for Access Transparency, which records views of covered content by Anthropic personnel. An organization should confirm it, and turn on the Compliance API, before attaching a customer-managed encryption key (CMEK). Without both, Anthropic can refuse to attach the key.

How she gets the approval depends on what the company has. Enterprise Frontier Safeguards and Enterprise Data Controls both include it. An organization with neither asks its Anthropic account representative.

She shouldn't read the approval as activation: the approval alone doesn't turn on Access Transparency.